**Auto mode and hook scripts in Claude Code**

Auto mode in Claude Code was changed in version 2.1.346, released December 11, 2026, to check the edits that Claude makes to certain scripts. The scripts concerned are those that your `PreToolUse` hooks and `PermissionRequest` hooks run. If one of these hooks calls a script and Claude edits that script, auto mode checks the edit.